# Questions and Answers: Thresholds and Plots in single-cell-rna-qc

These answers concern the single-cell-rna-qc skill, which performs quality control (QC) on single-cell RNA-seq data as part of Anthropic's Bio-Research plugin.

**Which thresholds can be changed from the command line?**
The pipeline script `qc_analysis.py` accepts `--mad-counts`, `--mad-genes` and `--mad-mt`, which set MAD outlier thresholds for counts, genes and MT% (mitochondrial percentage). A hard mitochondrial % cutoff is set with `--mt-threshold`, and `--min-cells` is the threshold for gene filtering. For different species, `--mt-pattern`, `--ribo-pattern` and `--hb-pattern` supply gene name patterns. The destination is chosen with `--output-dir`, and `--help` lists current default values.

**Can cells be filtered on MT% alone?**
Yes. One of the skill's examples uses functions from `qc_core.py` to flag cells above 10, then inverts the mask so that those cells are removed.

```python
calculate_qc_metrics(adata, inplace=True)
high_mt = apply_hard_threshold(adata, 'pct_counts_mt', 10, operator='>')
adata_filtered = filter_cells(adata, ~high_mt)
adata_filtered.write('filtered.h5ad')
```

**Can different cell types have different cutoffs?**
They can, provided that `adata.obs` contains `cell_type` metadata. Another example in the skill calls `apply_hard_threshold` once per subset. Since neurons tolerate higher MT%, their `pct_counts_mt` cutoff is 15, and the remaining cells are held to 8.

```python
neurons = adata.obs['cell_type'] == 'neuron'
other_cells = ~neurons
neuron_qc = apply_hard_threshold(adata[neurons], 'pct_counts_mt', 15, operator='>')
other_qc = apply_hard_threshold(adata[other_cells], 'pct_counts_mt', 8, operator='>')
```

**How are plots made in a custom workflow?**
The file `qc_plotting.py` has three functions. Comprehensive QC plots come from `plot_qc_distributions(adata, output_path, title)`. Filtering thresholds are visualized by `plot_filtering_thresholds(adata, outlier_masks, thresholds, output_path)`. Post-filtering plots are generated by `plot_qc_after_filtering(adata, output_path)`.